**The tinyshop sample and its rulebook**

Anthropic's claude-cookbooks GitHub repository contains, at `managed_agents/example_data/pr_review/tinyshop`, a piece of sample data called tinyshop. It is a made-up small shop service with a catalog, stock, orders, coupons, payments, shipping, emails and reports. According to its README, all data lives in memory in `tinyshop.store.Store`, `tinyshop.app.build_shop()` wires the parts together, and `tinyshop.api.handle()` is the way in.

Beside the code sits `RULES.md`, titled "Rules the code must keep". The file lists 35 numbered rules for the sample code, arranged under nine headings: who may do what, orders, money, stock, shipping, messages, reports and files, API, and the web page. The numbering runs continuously across the headings, from rule 1 on reading orders to rule 35 on screen-reader labels.

The orders group, rules 3 to 6, shows how the rules are written. Each order owns its data, so changing one order never changes another. Merging line items, the individual lines of an order, never loses quantity. Every change of an order's status writes exactly one audit entry, and that entry names who made the change.

The reports and files group is just as strict. Rule 25 makes times timezone-aware and in UTC everywhere, and it classes a time without an offset as bad input. Rule 27 says that paging through a list shows every order exactly once, which excludes both an order that is skipped and an order that turns up on two pages.